An online course platform has Claude write quiz questions for thousands of lessons in bulk. A few lessons end up with no quiz, because the Go importer assumes every entry coming back contains an answer.

Each request in the Claude Message Batches API has one of four outcomes. The Anthropic Go SDK tells them apart with a type switch on `result.Result.AsAny()`, where `result` comes from the `ResultsStreaming` stream:

```go
switch r := result.Result.AsAny().(type) {
case anthropic.MessageBatchSucceededResult:
    fmt.Println(result.CustomID, len(r.Message.Content))
case anthropic.MessageBatchErroredResult:
    fmt.Println(result.CustomID, r.Error.Error.Type)
case anthropic.MessageBatchCanceledResult:
    fmt.Printf("[%s] canceled\n", result.CustomID)
case anthropic.MessageBatchExpiredResult:
    fmt.Printf("[%s] expired - resubmit\n", result.CustomID)
}
```

A succeeded result carries the response message, and an errored one carries the API error. The remaining two types mark a request as canceled or expired. An expired request should be resubmitted, so the importer collects those lessons' `CustomID` values and sends them again in a new batch.